An application that sends the same long document or system prompt on every Claude API request has that text reprocessed each time. The same goes for a conversation history repeated across calls. The feature that avoids this repeated work is prompt caching. The developer pays once to store the content (the cache write) and then pays a reduced rate whenever a later call pulls it back (the cache read, or hit). Each charge is a multiple of the chosen model's base input price. Requests become cheaper and latency drops.